Visitors to Wen's language-exchange app on Zoom see a button inviting them to unlock everything, but clicking it does nothing yet. Wen wants to know which call belongs behind it and how to notice when that call fails.

The call is `zoomSdk.promptAuthorize()`, which asks a guest or unauthorized user to authorize a Zoom App. In the Guest Mode example of the Zoom plugin, in Anthropic's knowledge-work-plugins repository, it runs from the authorize button's click handler:

```javascript
document.getElementById('authorize-btn').addEventListener('click', async () => {
  try {
    await zoomSdk.promptAuthorize();
  } catch (e) {
    console.error('Authorization prompt failed:', e);
  }
});
```

The try/catch block logs a failed prompt to the console, so Wen can see the error. The example also lists `'promptAuthorize'` among the capabilities passed to `zoomSdk.config`, and it handles success separately by listening for the `onAuthorized` event.